**`Content-Type` of responses to MCP requests**

The `Content-Type` header on a Streamable HTTP response shows which of two forms a Model Context Protocol (MCP) server chose for a JSON-RPC request. In revision 2026-07-28, the server MUST return one of these:

```
Content-Type: application/json
```

```
Content-Type: text/event-stream
```

The first means a single JSON object. The second means a Server-Sent Events (SSE) stream scoped to that request. A client MUST support both forms.